The sec-default mod in Claude Code has three moves and nothing else, outside a stop (the state in which the engine reports that a mod the organization requires has stopped running). Hooks are functions `($, e, next)`, and the user tier holds the plugins a person installs.

- Continue past the user tier: `next.to(e, "append")`.
- Refuse a user-tier caller or module by name: a `deny` when `next.origin.tier` is `user`, or `{ refuse }` when a module's pinned `e.tier` is `user`.
- Pass the event on: `next(e)`.